When members of a Claude Enterprise organization should be able to ask again for a connector that was blocked, the organization's Connector Request Block for that connector has to be removed. One call handles one directory connector, identified by the ID of its listing in the connector directory. The Claude API method for the job is Delete Connector Request Block, at `DELETE /v1/organizations/connector_request_blocks/{directory_connector_id}`. It belongs to the Connectors API, which is in beta and which Claude Platform (Claude Console) organizations and organizations with HIPAA readiness enabled cannot use.